**Proposal: mirror accounting codes into claude.ai projects**

*Problem.* Our cost codes live in the accounting system, and our Claude Enterprise organization has more claude.ai projects than anyone can label by hand. Both conditions favor setting project tags (beta) through the Admin API. A project tag pairs a tag key, such as `cost_code`, with a value, such as `CC-4410`. Once tags are set, we can charge spend back by code and get one total for any group of projects that shares a value.

*Responsibilities.*

| Who | Task |
|---|---|
| Organization owner | Creates tag keys in claude.ai on the tags page (https://claude.ai/admin-settings/tags, under **Organization settings**) |
| Sync service | Sets each project's values through the Admin API |
| Report | Adds up usage and cost by value |

*Sequence for each project.* The service looks up the tag key, adds the value to the key's list when the key requires that, finds the project's ID, and sets the tag. It stores two identifiers per tag key. The `key` name (`cost_code`) is sent when setting or removing a project's tags. The `id` is sent when adding a value, as in this Python SDK call:

```python
import anthropic

client = anthropic.Anthropic()

tag_value = client.beta.organization.apps.project_tag_keys.values.create(
    "tkey_011CApj74oBi3YEPAowfXi4W",
    value="CC-4410",
)
```

Everyone in the organization can see tag key names and values, so the service must keep sensitive information out of them.

*Scheduling.* Reports assign usage to whichever value the project carried at the moment of use. A code change that reaches claude.ai late leaves the usage in between under the old value, so the sync should run soon after accounting updates a code.